An estimator at a make-to-order machine shop receives a customer inquiry with drawings and wants it carried from the first read to a priced quote, without picking a separate tool for each stage.

The `rfq-to-quote` skill in Anthropic's Claude for Manufacturing plugin, found in the GitHub repository anthropics/claude-plugins-official, does this job. RFQ means request for quote. The skill is the plugin's Chain 1, a sequence of skills run in order. It has three member skills: `customer-inquiry-intake`, `data-consolidate` and `quote-build`. Between `data-consolidate` and `quote-build` sits the design step, which `rfq-to-quote` runs itself instead of handing it to a member.

To start it, the estimator says something like "take this RFQ all the way to a quote" or "run the RFQ chain." The chain pauses while the customer answers questions, often for days, and nothing reaches the customer until the estimator releases it.